Enterprise Frontier Safeguards, abbreviated EFS, is something you can offer to your end customers, the customers who use Claude through your product or platform. Offering it involves accepting the EFS terms. Among the paths for Claude API user profiles, "Offer Enterprise Frontier Safeguards to your customers" is the one to follow if you accept those terms and offer EFS.